**How to clear Binder Gauntlet designs for the bench**

The guide for Binder Gauntlet, a de novo miniprotein binder skill in Anthropic's anthropics/life-sciences repository, asks for five checks by hand before anyone orders or expresses a design, or shows it outside the team.

1. Open several design models next to the target structure and confirm that the binder sits on the claimed site with a plausible interface.
2. Search every sequence against public databases and your own collections for close matches to known proteins and to existing binders of this target.
3. Read the dossier's developability table against the rules of your expression system.
4. Read the dossier's "not checked" section against your own diligence list.
5. Confirm that the team applied the verdict of the held-out predictor, the one kept out of the design session.

The guide also says to read your dossier against `backtests.md`. Its §2 gives a public reference panel of small-protein drugs with computed descriptor ranges, and it names three things to catch in round one for helical de novo designs: a sequence with no tryptophan or tyrosine, which rules out an A280 measurement; deamidation-prone Asn and Asp motifs in the interface; and alanine-rich stretches that read as hydrophobic on sequence scales.

Take care where the material sits. Nothing is sensitive on the first run, which uses a public target. On your own targets, the target identity, the site and the designed sequences may all be confidential to your programme. Keep the work volume, image registry and outputs where such material is allowed, and remember that the transcript and job logs contain it too.

Surviving designs are candidates for expression and a binding assay. A qualified protein scientist chooses what goes forward, and no one can say that a design binds until the assay.